**Work, report, repeat: a loop pattern for long Python MCP tools**

A job that divides into parts can avoid a timeout in Claude Code by doing one part, reporting the count, and continuing. In the MCP Python SDK, the tool is an `async def` function under `@mcp.tool()` that takes `ctx: Context`. Its loop awaits the work and then `ctx.report_progress`, which sends the progress update. The result string is returned after the loop ends.

```python
from mcp.server.mcpserver import Context

@mcp.tool()
async def install_on_tablets(version: str, ctx: Context) -> str:
    """Install a software version on all 12 tablets."""
    for tablet in range(1, 13):
        await install(version, tablet)
        await ctx.report_progress(tablet)
    return "All 12 tablets have the new version."
```

The tool shown, `install_on_tablets`, applies the pattern to 12 installations of about a minute each.